Product Legal is an Anthropic plugin for Claude that runs launch reviews against a team's internal framework, checks marketing claims for substantiation, and answers risk questions from teams across the business. Regulatory Legal, another of the 12 practice-area plugins, monitors regulatory developments and filters them to the team's materiality threshold. It compares new rules against the team's policy library and tracks gaps and comment deadlines.